**Voice mode and usage limits in Claude**

Voice mode in the Claude apps lets a user speak with Claude and listen to its answers, and those voice conversations count toward the user's regular usage limits. The limits depend on the subscription plan. Voice mode is available on Free, Pro, Max, Ultra, Team, and Enterprise, and on each one, spoken conversations use up that plan's regular allowance.